One variable called `VERSION` drives every line of a deployment script at a pet-food subscription service. The developer set it to 3.0.0 and assumed that both container images for the Claude connection would carry that same number.

That assumption does not hold for the MCP tunnel stack in Claude Enterprise. A release takes its name from the version of its Helm chart, and the images inside it have version numbers of their own. Release 3.0.0, published on December 15, 2026, shows the gap: the chart `tunnel` was `3.0.0`, while the proxy image `tunnel-gateway` shipped as `v1.0.0` and the tunnel client image `tunnel-client` shipped as `v0.4.9`.

The script needs three separate values rather than one. In tickets and conversation, "release 3.0.0" refers to the chart version and to the set of images listed with it.